The pattern called webhook-driven wake has a fixed sequence for a Claude Managed Agents self-hosted worker, the process that executes an agent's tools on your infrastructure. When a `session.status_run_started` delivery arrives:

1. Verify it with `client.beta.webhooks.unwrap()`.
2. Acknowledge the delivery.
3. In a background task, drain the environment's queue with the work poller.
4. Pass each item that the poller claims to `handle_item()`.

The drain stays out of the HTTP handler because a session run outlives the webhook delivery timeout. The process must remain alive until the background task completes.